`traces` is the optional object on a Claude API telemetry destination that configures the traces an OpenTelemetry collector receives. It has four settings: `content_mode`, `enabled`, `endpoint_url` and `max_content_bytes`. Omit the object and each setting takes its default. `traces.enabled` is a boolean that determines whether traces are sent to the destination. It is true by default on create, and `null` is not a valid value for it.

```json
{
  "traces": {
    "enabled": true,
    "content_mode": "metadata_only"
  }
}
```